# Anatomy of one List chats request, parameter by parameter

The curl command below calls List chats, the Compliance API endpoint that pages through claude.ai chat metadata for a Claude Enterprise organization.

```bash
curl -G "https://api.anthropic.com/v1/compliance/apps/chats" \
  -H "x-api-key: $ANTHROPIC_COMPLIANCE_ACCESS_KEY" \
  -H "anthropic-version: 2026-10-21" \
  --data-urlencode "order_by=updated_at" \
  --data-urlencode "updated_at.gte=2025-06-01T00:00:00Z" \
  --data-urlencode "limit=100"
```

`x-api-key` carries a Compliance Access Key. No `user_ids[]` parameter is present, so the query is organization-wide.

`order_by=updated_at` sets the sort key. Without it, the list sorts by `created_at`. Either way the order is ascending, with the oldest chats first, and chats that tie on the sort field are ordered by `id`.

`updated_at.gte` is a time bound, and in an organization-wide query it has to agree with the sort key. Bounds on `updated_at.*` go with `order_by=updated_at`, while bounds on `created_at.*` go with the default `order_by=created_at`.

The response holds a `data` array and three pagination fields: `first_id`, `last_id` and `has_more`. To move forward to newer chats, repeat the request with the returned `last_id` as `after_id`. These cursor values are opaque and belong to the sort key that produced them. An `after_id` obtained under `order_by=updated_at` draws a 400 error under `order_by=created_at`, and the reverse holds too.

Each entry in `data` describes a chat without its conversation. The fields include `id`, `name`, `created_at`, `updated_at`, `deleted_at`, `href`, `model`, `organization_uuid`, `project_id`, `user` and `tags`. Message content, attached files and inline artifacts (structured documents that Claude generates inside a chat) come from a second endpoint, Get chat messages, called once per chat ID at `GET /v1/compliance/apps/chats/{chat_id}/messages`.